Omar maintains an electronics store's Android app and is about to move to a newer version of Zoom's customer support kit. He wants to find out what has been marked for retirement and how to protect his code from changes he didn't expect.

The deprecation notes in the Zoom plugin's Android reference map, kept in the GitHub repository anthropics/knowledge-work-plugins, give two pieces of advice for the Zoom Contact Center Android SDK. The first is to review `deprecated.html` in each SDK version package, so Omar opens the file that comes with the version he is adopting. The second reads: "Keep runtime guards for enum/value additions and optional callbacks."

A runtime guard is a check made while the app runs. Omar keeps such checks wherever his code reads enums like `ClientEvent` or `IMStatus`, which may gain values, and wherever it depends on an optional callback.